**Q: Which kubectl query tells me what Secret each of my MCP tunnel pods takes its token from? Claude Enterprise, Helm install, halfway through a connect token change.**

A: Query the gateway pods for the Secret behind their `TUNNEL_TOKEN` environment variable:

```bash
kubectl -n mcp-tunnel get pods -l app.kubernetes.io/instance=mcp-tunnel,app.kubernetes.io/component=gateway \
  -o jsonpath='{..env[?(@.name=="TUNNEL_TOKEN")].valueFrom.secretKeyRef.name}'
```

The output is the connect token Secret that each pod reads. Carry on with the replacement only if the new Secret's name appears and no other name does. This check belongs to the path where you created a new Secret for the token yourself. If your install has another name, use it wherever `mcp-tunnel` appears in the command.